**Q: What does my MCP server actually have to implement to support CIMD?**

The auth reference in Anthropic's `build-mcp-server` skill lists four responsibilities for a server that supports CIMD (Client ID Metadata Document), the OAuth 2.0 method in which the host's `client_id` is the HTTPS URL of its metadata:

1. Serve OAuth Authorization Server Metadata (RFC 8414) at `/.well-known/oauth-authorization-server`, including `client_id_metadata_document_supported: true`.
2. Serve an MCP protected-resource metadata document that points at that authorization server metadata.
3. At authorize time, fetch the `client_id` as an HTTPS URL, validate the client metadata that comes back, and proceed.
4. Validate bearer tokens on incoming `/mcp` requests.